**Q: Declared an icon for my MCP App, Claude still shows the old connector icon, zero errors. Bug?**

Probably not, because the fallback is silent by design. If none of your declared icons satisfies the requirements, Claude uses the listing's logo or the connector's icon and reports no error.

Recheck the requirements first: an inline PNG or JPEG `data:` URI, 64 to 128 px and under 10 KB, a `serverInfo` within about 16,000 characters of JSON, a Verified listing or a custom connector whose address matches no directory listing, and a tool title and custom connector name free of Claude's and Anthropic's names. If everything passes and the icon is still missing, your organization may lack access, or that conversation may not offer declared icons.